Editors at a recipe publisher begin every conversation with their agent by pasting the same three pages of house style, covering measurement units, ingredient order, and tone. Sometimes an editor forgets and has to start over.

They are using a prompt for something that recurs. Prompts are conversation-level instructions suited to one-off tasks, such as "shorten this introduction." Guidance needed across many conversations belongs in a skill, which in Claude Managed Agents is a reusable, filesystem-based resource holding workflows, context, and best practices.

Skills differ from prompts in two ways. They load on demand, and they remove the need to provide the same guidance repeatedly across multiple conversations.

The publisher's developer can create the house style as a custom skill with the Skills API and reference its `skill_id` in the agent's `skills` array. The agent then uses it automatically when relevant, and editors type only the day's request.